The `type` key of `cache_miss_reason` is the discriminator of a union with six members in Claude API cache diagnostics, the feature that explains prompt cache misses.

| `type` | Role |
| --- | --- |
| `model_changed` | Identifies the first divergence point |
| `system_changed` | Identifies the first divergence point |
| `tools_changed` | Identifies the first divergence point |
| `messages_changed` | Identifies the first divergence point |
| `previous_message_not_found` | No comparison was produced |
| `unavailable` | No comparison was produced |

A non-null reason therefore does not always name a change in the request.